**Where an MCP App finds Claude's colors, fonts and border values**

Claude supplies four families of color properties to an MCP App: backgrounds (`--color-background-*`), text (`--color-text-*`), borders (`--color-border-*`) and rings (`--color-ring-*`). Three more families cover fonts (`--font-*`), border radius (`--border-radius-*`) and border width (`--border-width-*`). These are CSS custom properties, and the widget receives them in the `styles.variables` field of the `hostContext` object when it connects.